Moving a setting with several entries from the YAML file of a self-hosted Claude Managed Agents server into an environment variable changes how it is written. The YAML list becomes one string with commas between the entries; that is the rule for list settings. Lengths of time need a unit after the number, such as `1h`, `5m`, or `30s`, which is the duration format. Whole numbers are bare digits, never signed, zero-padded, or grouped with underscores, which is the integer format.